Eight to ten minutes is a normal length for a Claude Managed Agents run, according to the launch-your-agent Claude Code skill, so a long wait need not mean that anything is wrong. The other cause it names is a curl command missing the `-N` flag. Polling `.status` is the alternative that the skill recommends for this situation, which its troubleshooting list files under a stream that looks hung.